Dana administers software for a consulting firm where analysts and interns should have different permissions in Claude. She wants to ship one identical app to everyone and adjust the rules from her browser afterward.

For Claude Desktop on third-party (3P), the standard app running in third-party inference mode, the Enterprise Admin Console delivery model works this way. The only thing deployed to devices is the app. When a person signs in with their work account, the app downloads that user's configuration. The settings live in the Enterprise Admin Console, which Anthropic hosts and which the firm's administrators edit in a browser.

Per-user values come from permission policies set per group of users, so Dana can give analysts one policy and interns another. She saves a configuration in the console first, and staff then install the app and sign in.